Six costing methods are available when an organization chooses how TRES Finance calculates the cost basis of its crypto assets. They are written `FIFO`, `FIFO_IMPAIRMENT`, `LIFO`, `AVG`, `MAX_GAINS` and `MAX_LOSSES`. A user of the tres-cost-basis skill, which ships in the TRES Finance Claude Code plugin, picks from this set when setting a strategy. In the GraphQL API the six values make up the enum `CostBasisStrategy`, used in a variable declaration like this:

```graphql
$defaultStrategy: CostBasisStrategy!
```